The research-synthesis skill in Anthropic's Design plugin (repository anthropics/knowledge-work-plugins) uses paired examples to explain two of its tips. For separating observations from interpretations, it labels "5 of 8 users clicked the wrong button" an observation and "The button placement is confusing" an interpretation. For quantifying, it calls "Most users" vague and "7 of 10 users" specific.